**Q: Newbie question, sorry. After I install Go LSP (gopls) in Claude Code, I have to switch the language server on myself whenever I work on Go, don't I?**

You don't. Once the Go LSP (gopls) plugin is installed in Claude Code, the language server activates automatically for `.go` files. The server in question is gopls, the official Go language server, which the plugin integrates into Claude Code. Installation is the condition, and the `.go` file type is what the automatic activation applies to. With the plugin in place, you can go straight to asking Claude for help with your Go code.